**No API keys on Claude Models on Google Cloud (Anthropic managed)**

Claude Models on Google Cloud (Anthropic managed) doesn't use API keys, and it bills through Google Cloud. When following a Claude API sample or a course, skip any step that gets or stores an API key or checks for credit. In Claude Code courses, skip steps that log in to an Anthropic account, because Claude Code reaches Claude through your Google Cloud project.